**Q: I'm new to plugins for Claude and I spend a lot of my week in lemlist. What is the lemlist plugin supposed to let me do, and how would I interact with it?**

According to its listing in the Claude marketplace, the lemlist plugin covers three activities: managing lemlist campaigns, searching leads and analyzing performance. The listing says you do all three through natural conversation. Its exact wording is "Manage lemlist campaigns, search leads, analyze performance - all through natural conversation." Among the tools the listing names are `get_campaign_details`, `create_campaign_with_sequence` and `lemleads_search`. The page, hosted on claude.com, includes an "Add to Claude" option.